**New to PKI here. I'm deploying MCP tunnels by Helm without programmatic access and need my own CA. What exactly do I run?**

For a manual deployment of Anthropic's MCP tunnel Helm chart (research preview on Claude Platform), generate a self-signed CA with `openssl` 1.1.1 or later, from a directory containing a `data` folder:

```bash
openssl req -x509 -newkey rsa:2048 -nodes \
  -keyout data/ca.key -out data/ca.crt \
  -days 3650 -subj "/CN=mcp-tunnel-ca" \
  -addext "basicConstraints=critical,CA:TRUE" \
  -addext "keyUsage=critical,keyCertSign,cRLSign" \
  -addext "subjectKeyIdentifier=hash"
```

This writes the key to `data/ca.key` and a certificate valid for 3650 days to `data/ca.crt`. Keep all three `-addext` lines. Spelling the extensions out means the CA meets the tunnel's certificate requirements whatever defaults your distribution ships in `openssl.cnf`.